`state_changes` has no place on an error result. In the Claude API's browser use tool (`browser_toolset_20260801`), this array lives in the `browser_state` block and reports side effects such as downloads, but a result marked `is_error: true` must never carry it. When a download starts, completes or fails during a call that ends in an error, keep the event and report it on the next successful result instead.